**New to Managed Agents here. My Sentry autofix agent isn't reaching Sentry at all. Where should I look?**

The symptom tells you which setting to check in the Sentry autofix quickstart. An `mcp_egress_blocked_error` means `environment.yaml` is missing this line:

```yaml
allow_mcp_servers: true
```

Restore it and re-run `./agents/setup.sh`.

A session that never calls a Sentry tool, or that parks waiting for a confirmation, has a different cause. The tools were disabled or set to `always_ask` in the Console after an agent update. Open the Console and set the five tools back to enabled and always allow.